**What's the difference between "Claude Code 101" and "Claude Code in action"? I already use Claude Code a bit but want to leave it running on bigger jobs.**

For your goal, choose "Claude Code in action". That Claude Academy course teaches you to run long, hands-off Claude Code sessions you can trust by steering, configuring, automating and verifying them. It has 9 lessons and 1 quiz and takes 1 hour. "Claude Code 101" teaches using Claude Code on your codebase, so that tasks that took an afternoon can fit in one session. It is slightly longer, with 12 lessons and 1 quiz over 1.5 hours.